Background subagents, the default kind in Claude Code, keep every MCP tool, plus `SubagentHandback` if they report through that tool. They also keep these built-in tools: `Read`, `Grep`, `Glob`, `LSP`, `Bash`, `PowerShell`, `Edit`, `Write`, `NotebookEdit`, `WebFetch`, `WebSearch`, `TodoWrite`, `Skill`, `ToolSearch`, `EnterWorktree`, `ExitWorktree`, `Monitor`, `TaskStop`, `SendMessage`, `Artifact`, `ListPlugins`, `ListSkills`, `SearchPlugins`, `SearchSkills`, and `REPL`. Before Claude Code v2.1.280, background subagents couldn't use `LSP`.